**Filtering client-side because the narrower listing seems missing**

An event-planning startup runs one agent session per event. To show an event's files, its C# code lists everything and guesses from file names. The developer heard of a session filter but has been calling `client.Files`.

That filter is `scope_id`, which limits a Files API list to the files of one session when the request carries a Managed Agents beta header. Files features in beta are reached through the SDK's beta namespace, with the feature's beta name passed along. In C# that means `client.Beta.Files` with the name in `Betas`.

Other SDKs take the beta name in these places:

| SDK | Betas go in |
| --- | --- |
| Python, TypeScript, PHP, Ruby | `betas` |
| C#, Go | `Betas` |
| Java | `.addBeta()` |
| Rust | `.add_beta()` |

With `scope_id` set, the name-guessing code can go.